**`https://zoom.us/oauth/revoke`**

`https://zoom.us/oauth/revoke` is the Zoom endpoint an app calls to revoke an OAuth token explicitly. The app POSTs a form-encoded `token=<access_token>` with `Authorization: Basic` plus the base64 of `CLIENT_ID:CLIENT_SECRET` and `Content-Type: application/x-www-form-urlencoded`. In the `revokeToken` example from the token-lifecycle guide of the partner-built Zoom plugin (anthropics/knowledge-work-plugins), the user's stored tokens are then deleted from the database.

```javascript
const revokeToken = async (access_token) => {
  await axios.post(
    'https://zoom.us/oauth/revoke',
    qs.stringify({
      token: access_token
    }),
    {
      headers: {
        'Authorization': `Basic ${Buffer.from(
          `${CLIENT_ID}:${CLIENT_SECRET}`
        ).toString('base64')}`,
        'Content-Type': 'application/x-www-form-urlencoded'
      }
    }
  );
  await deleteUserTokens(userId);
};
```